A ski resort's lift-status announcer is being rewritten from Java into Rust, while a small Go worker posts the same notices to signboards. All three must switch on the same pair of experimental Claude features, and copying the Java line into the other two gets nowhere.

Each Claude SDK has its own syntax for enabling two betas, meaning experimental features that aren't yet in the standard API. Java chains one call per name:

```java
.addBeta("feature1").addBeta("feature2")
```

Rust passes both names together:

```rust
.betas(["feature1", "feature2"])
```

Go uses a slice typed as `anthropic.AnthropicBeta`:

```go
Betas: []anthropic.AnthropicBeta{"feature1", "feature2"}
```

Requests go through the beta namespace, which is `client.beta()` in Java and Rust and `client.Beta` in Go. The SDK then sends the `anthropic-beta` header. Replace `feature1` and `feature2` with the exact documented beta names.